**How an MCP client gets from a 401 to an MCP response**

A request sent without credentials earns `401 Unauthorized` at the start of the example discovery flow in version 2026-07-28 of the Model Context Protocol (MCP) specification, while the request at the end earns a real MCP response. Both go to the MCP server. The difference is that the later one carries the access token obtained from the authorization server. Further exchanges between client and MCP server proceed in the same way, using a token that is valid.